A product manager for a hosted data service loves his release announcement, which says the service never goes down, is 100% accurate and always syncs. A colleague points out that a single bad day would prove him wrong.

That is how the marketing-claims-review skill in Anthropic's claude-for-legal product-legal plugin describes absolute claims: they leave no room for error, and one counter-example makes them false. Its fix patterns replace the absolute with something defensible. "Never goes down" becomes "99.9% uptime", backed by an SLA (service level agreement) that defines it. "100% accurate" becomes a specific, substantiated percentage tied to a benchmark. "Always" and "Every" soften to "Typically" and "Most". Adding fine print is not assumed to solve the problem; the skill says to research whether qualifications cure the issue in the applicable jurisdiction.